The head of a customer research team gets a spreadsheet of automated grades for the themes Claude extracted from interview notes. A second model produced the grades, and nobody on her team has looked at a single graded answer.

That model is an LLM judge, and its reliability needs testing before it is trusted with free text, where code can't check the result. She should take a handful of saved answers from the eval, grade them by hand, and compare her grades with the judge's verdicts, its decisions on each answer. A judge should agree closely with human experts. Where she and the judge disagree, the fix is to make the rubric clearer and run it again. The rubric is the written set of rules for what counts as correct and incorrect. A teacher likewise grades a few essays before trusting an assistant with the rest.